The parser in a restaurant staffing planner throws an exception: it found a call to run code but no output to go with it. The planner gives Claude a developer-written tool that fetches reservations, together with the Claude API's code execution tool for forecasting. In this turn Claude called both.

This is expected behavior. When a client tool (one the application runs itself) is called alongside code execution, the API returns the code execution call without its result. That result comes in a later response, once the application has sent back the `tool_result` blocks for its client tools.

The planner should treat the unmatched code execution call as pending rather than failed. It runs the reservations lookup, returns the `tool_result` block in the next request, and reads the code execution result from a response that follows.